**Deployment and reference examples in the MCP TypeScript SDK repository**

`hono`, `bearer-auth-web`, `standalone-get`, `sse-polling`, and `todos-server` are runnable server and client pairs under `examples/` in modelcontextprotocol/typescript-sdk, the MCP TypeScript SDK repository. The first two, `hono` and `bearer-auth-web`, show serving on Hono or another web-standard runtime. The next two, `standalone-get` and `sse-polling`, show how to run sessionful 2025-era HTTP deployments. `todos-server` is a reference server that shows every server feature. Anthropic's mcp-builder skill lists them in its Node/TypeScript SDK v2 guide.